# Reading the Threats Table in an Agent-Drafted Threat Model

The vulnerability detection agent recipe in the Claude Cookbook, published April 22, 2026, builds a Python pipeline on the Claude Agent SDK with `claude-opus-4-7`. Its first stage, the bootstrap, drafts a threat model from code alone. Section 4 of that draft is a table with six columns: id, threat, surface, asset, impact and likelihood. The target, `canary.c`, is a small C program with planted bugs that reads up to 4096 bytes from the path in `argv[1]` and picks a parser from the first byte.

In the sample run, `claude-opus-4-7` read only `canary.c` and recorded seven threats, giving file and line references for code-level bugs:

| id | threat | lines | likelihood |
| --- | --- | --- | --- |
| T1 | Heap overflow into a 32-byte `malloc` in `parse_alpha` | canary.c:8-9 | high given a malicious file |
| T2 | Stack overflow into a 16-byte array in `parse_bravo` | canary.c:15-16 | high |
| T3 | Use-after-free in `parse_charlie` when the first payload byte is `0xff` | canary.c:23-26 | medium–high |
| T4 | Unchecked `malloc` return, causing NULL-dereference DoS | canary.c:8, 22 | low in normal operation |
| T5 | Heap address leaked by `printf("%p", p)` | canary.c:27 | high combined with T1/T3 |
| T6 | Unvalidated `argv[1]` path (symlinks, device nodes such as `/dev/zero`) | none cited | unknown |
| T7 | Silent truncation at 4096 bytes | none cited | low |

T1 to T3 are one memory-safety bug per parser. T4 to T7 reach past memory corruption into stability, information disclosure, path handling and logic. The T2 row also carried a caveat: the trailing `name[15]=0` does not stop the overflow and only shortens the string that gets printed.

Running the agent against a real codebase requires authorization to assess that code.